**Listing the oldest user profiles first**

To read user profiles from oldest to newest on the Claude API, the default descending direction has to be flipped. That is done by passing `asc` in the `order` query parameter of List User Profiles (`GET /v1/user_profiles`). The same value puts names in ascending order when the sort field parameter, `order_by`, is `name`. Leaving `order` out means `desc`: newest profiles first, or names in descending order.

```bash
curl "https://api.anthropic.com/v1/user_profiles?order=asc" \
    -H 'anthropic-version: 2026-10-21' \
    -H "Authorization: Bearer $ANTHROPIC_API_KEY"
```